**Why an `http://` callback gets `InvalidParams` from `events/subscribe`**

A client that tries to register a plain `http://` webhook callback with an MCP server gets its request refused. SEP-3415, the MCP Events extension created 2026-10-05, makes TLS mandatory for callback URLs so that neither the event payloads nor the signing secret in `delivery.secret` travel as cleartext. The refusal is a MUST for servers and is reported as `InvalidParams` on the `events/subscribe` call. The fix is to supply an `https://` address in the `delivery.url` field.